Is a file erased the instant its timer runs out in the Claude Files API? Not necessarily. You lose the ability to retrieve the content and regain the quota it used, but the content may be kept for a limited time for safety review, with permanent deletion following. So treat the `expires_at` deadline as a lifecycle feature and not as a guaranteed-deletion control. When a file should go before that deadline, call `DELETE /v1/files/{file_id}`.